A 402-line inventory agent was the planned starting point for one hands-on session at Code w/ Claude 2026 Tokyo. Attendees would take over that agent, break it apart live on Claude Managed Agents, and run evaluations, or evals, following each change in order to see what flipped. The stated aim was to learn "by doing" a decision framework for placing logic in tools, skills, or subagents. This session was the workshop titled "Tool, skill, or subagent? Decomposing an agent that outgrew its prompt."